**payroll-prep (small-business plugin)**

payroll-prep is a skill in Anthropic's small-business plugin, kept in the GitHub repository anthropics/knowledge-work-plugins. Its job is to get payroll ready to run. The skill pulls timesheets from Gusto, QuickBooks Payroll or an uploaded spreadsheet, adds up regular, overtime and PTO (paid time off) hours for each person, and stages the run. The business owner then approves the run line by line, and no money moves before that approval.